For a code-review bot deployed on Cloud Run, a developer is writing a smoke test to run after each release. The test trades the bot's Google-signed token for Claude API credentials, and it needs something definite to assert on so that a broken setup turns the build red.

In Workload Identity Federation (WIF), the trade happens at `POST /v1/oauth/token`. A successful exchange returns two values the test can check. The `access_token` starts with `sk-ant-oat01-`, and it is what the bot then uses to call the Claude API. The `expires_in` value is given in seconds. A shell script that runs longer than `expires_in` has to refresh on a timer and repeat the exchange. If the test instead sees a `401` `authentication_error` with the message `Authentication failed`, the deny reason is on the authentication history page in the Claude Console.